The Tactiq plugin opens its Claude marketplace listing with a one-line description: "Your meetings in Claude: transcripts, summaries, quotes and decisions, with sources." That line names four kinds of meeting material that the plugin brings into Claude, and it says that they come with sources. The meetings in question are those from Google Meet, Zoom and Microsoft Teams.